**Design note: one intake process for all hiring managers in Claude Cowork**

**Goal.** Each hiring manager should go through an identical intake, the interview that defines a new role, and recruiting should have a complete spec before the first call instead of after it.

**The skill holds the standards.** The base is `/recruiting-pipeline`, a skill from the Human Resources plugin for Claude Cowork. Plugin skills are meant to be adapted, so after a good run we ask Cowork to "edit the /recruiting-pipeline skill with my feedback." Saving the task's work as a new skill is the alternative. Once customized, the skill carries our intake questions, our leveling guide, and our spec template.

**Sharing spreads it.** The customized skill can be shared with teammates, which is how every manager ends up answering the same questions.

**A schedule triggers it.** Cowork creates scheduled tasks from `/schedule` typed in the prompt or from Scheduled in the sidebar. Ours reads:

```
/schedule Weekdays at 9am, check Hiring for any new subfolder, run /recruiting-pipeline in each one, and save the intake transcript and finished role spec there.
```

When a req is approved and its folder appears under Hiring, the customized skill starts the conversation. Both outputs, the transcript and the spec, are written to that role's folder.

**System access is the user's decision.** Cowork is more powerful when it works directly with a user's systems, which is the job of connectors. They are configured under Customize → Connectors in Cowork, and the user controls permissions and access.